# How to Pre-Warm the Claude Prompt Cache in Python

The first request that uses a new prompt prefix on the Claude API has to write the cache, and it carries the latency of a cache miss. Pre-warming moves that work earlier. At startup, or on an interval, the application sends a request with `max_tokens: 0`. The API performs prefill, meaning it processes the input, and writes the cache at the `cache_control` breakpoint.

**1. Send the warm-up call.** This example uses the Python SDK and `claude-opus-5-6`:

```python
client.messages.create(
    model="claude-opus-5-6",
    max_tokens=0,
    thinking={"type": "adaptive"},
    output_config={"effort": "high"},
    system=[{
        "type": "text",
        "text": SYSTEM_PROMPT,
        "cache_control": {"type": "ephemeral"},
    }],
    messages=[{"role": "user", "content": "warmup"}],
)
```

The `thinking` and `effort` values shown are examples. Replace them with the settings that the real traffic uses.

**2. Mark the right block.** `cache_control` goes on the last block that the warm-up shares with real requests, which is the system prompt or the tool definitions. Keep it off the placeholder user message. Avoid top-level automatic caching for this call too, because it would key the cache to the placeholder.

**3. Pick any placeholder.** The text `"warmup"` has no special meaning. Any non-whitespace string works. It is read during prefill and never answered.

**4. Read the response.** The call returns immediately with `content: []`, `stop_reason: "max_tokens"` and a populated `usage` block. No output tokens are billed. The normal cache-write charge applies to the tokens reported in `cache_creation_input_tokens`.